Reading a top-level `error` from a `workflow_run.status_ended` event finds nothing in Claude Managed Agents (beta), even for a dynamic workflow run that failed, because the event has no such field. The details are nested inside `result`, and only an `"error"` result has them, so `completed` and `stopped` runs carry none. The failure's category is at `result.error.type`. A brief server-written sentence, free of the run's content and fine to put in logs, is at `result.error.message`.